Listeners in the email-agent demo (Anthropic's claude-agent-sdk-demos repository, TypeScript) are scripts triggered by email events, and when they need Claude to analyze a message, the request goes out through `anthropic.messages.create` from `@anthropic-ai/sdk`. The conversation holds a single user message containing the listener's prompt, `max_tokens` is fixed at 4096, and the client takes its key from `process.env.ANTHROPIC_API_KEY`. The context method that performs this is `callAgent`, and the text it sends is the `prompt` field of its options:

```typescript
messages: [
  {
    role: "user",
    content: options.prompt
  }
]
```